`Deserialize()` converts a non-streaming raw response in the Anthropic C# SDK into an instance of a C# class. A raw response is what a call prefixed with `WithRawResponse` returns, and it exposes headers, the status code and the raw body. For `Messages.Create`, awaiting `Deserialize()` produces a `Message`. In this code `client` is an `AnthropicClient` and `parameters` is a `MessageCreateParams`.

```csharp
using System;
using Anthropic.Models.Messages;

var response = await client.WithRawResponse.Messages.Create(parameters);
Message deserialized = await response.Deserialize();
Console.WriteLine(deserialized);
```